**Never used threads before. Claude paused twice in one turn. Which message ID do I point at to continue, and what else goes in the body?**

Point at the latest paused response, so the second one. A resuming request on a Claude API message thread with Resumable Messages (beta) has empty `messages`, includes the token, and leaves `system` and `tools` out:

```json
{
  "model": "claude-opus-5-6",
  "max_tokens": 32768,
  "messages": [],
  "thread": { "type": "continue", "previous_message_id": "msg_01XFDUDYJgAACzvnptvVoYEL" },
  "resumption": { "type": "enabled", "token": "Er0BCkYIBxgC..." }
}
```

The thread already stores the complete blocks, and the token is the part you keep. Send two beta headers with this request, `message-threads-2026-08-12` and `resumption-2026-10-08`. Both belong on every request of the thread, starting with the first.